Zapier's billing unit is the task, according to `use-zapier.md`, the Zapier reference of the build-connector skill in Anthropic's Small Business plugin. A task is roughly every `execute_zapier_*_action` call that runs, a pattern that covers `execute_zapier_read_action` and `execute_zapier_write_action`. The reference requires that the cost estimate go in front of the business owner before any build starts.